The `determination` field states an organization's finding for a Safety Case as a whole, and Anthropic's Safety Cases API (beta) requires it in a response. It accepts two values. Choosing `violation` makes a second field, `policy_categories`, required, where the confirmed categories are listed. Choosing `no_violation` means `policy_categories` is either left out or sent as an empty list. The response closes the Safety Case and can't be revised.